An institutional-quality initiation report is the goal of a 5-task workflow in the equity-research plugin of Claude for Financial Services (the GitHub repository anthropics/financial-services). That workflow belongs to the `initiating-coverage` skill. The entry point that tells Claude to load this skill and begin the five tasks is the plugin's `initiate` command. According to the repository's README, its agents draft analyst work product and do not make investment recommendations, and users are responsible for verifying outputs.